**Where `auto_open.default_on` must be listed**

`auto_open.default_on`, the slug that stops Claude for Excel, PowerPoint, and Word from marking files to reopen Claude, has to appear in every source that returns `disabled_features`. A list from a bootstrap endpoint or from the organization's own Entra claims replaces the manifest's list. The slug can't be set in the Enterprise Admin Console. If any other feature is turned off there, the console's list replaces the manifest's `disabled_features` for members who sign in to the organization, and the slug no longer applies to them.